**How do I get rid of a Managed Agents session on Bedrock for good?**

Send a `DELETE` request to the Delete Session (Amazon Bedrock) endpoint, which belongs to the Claude API beta. The route is:

```
DELETE /anthropic/v1/sessions/{session_id}
```

Put the identifier of the session you want removed in place of `{session_id}`. The deletion is permanent, so check that you have the right ID before you send the request. On Amazon Bedrock the path begins with `/anthropic`, followed by `/v1/sessions/` and then the session ID. A successful call answers with a confirmation object whose `type` is `"session_deleted"`.